Two colleagues at a podcast-hosting company are still debating whether Claude's episode summaries should lose points for length. One of them has the test script open and suggests trying five episodes now, since five is hardly anything.

The trial should wait. The script is the runner of an eval, the part that sends each test input through the Claude-powered app so that the output can be graded. A pilot, meaning a small first run, makes paid calls however few inputs it has. Open design questions such as the rubric, the written criteria for grading, should be closed first. Whoever owns the eval then gives an explicit OK, and only after that does the first paid call go out. Sliding quietly from "let's refine the rubric" to "I ran it" costs trust faster than it costs tokens. The podcast team settles the length rule, confirms it, and then starts the pilot.